**Decision guide: does a task fit the MagicSchool Connector?**

The MagicSchool Connector (MagicSchool AI on the Claude marketplace) links Claude to an educator's MagicSchool Resource Library, where saved teaching materials are kept. Its listing names a single tool, `import_document_to_resource_library`, and describes the connector as import-only by design. Four questions sort most tasks.

**Is the goal to put new content into MagicSchool?** That fits. The connector can save new content that the user chooses to send.

**Is the goal to look something up that already exists in MagicSchool?** That does not fit. Existing MagicSchool documents and Resource Library items cannot be read, searched, retrieved or exported through the connector, and neither can chat history.

**Does the task depend on school information?** The connector cannot supply it. Student data, classroom data, connected school systems and district knowledge fall under the same limit: no reading, searching, retrieval or export.

**Is MagicSchool expected to produce the content?** The connector does not work that way. It does not use Raina, MagicSchool tools or MagicSchool AI providers to generate content. What it does is save material that the user sends.

| Task | Fits the connector? |
|---|---|
| Save new content to the Resource Library | Yes |
| Search or retrieve existing Resource Library items | No |
| Export existing MagicSchool documents | No |
| Read student or classroom data | No |
| Generate content with Raina, MagicSchool tools or MagicSchool AI providers | No |